An operations director was preparing a planning meeting in June 2024 and needed a list of the kinds of jobs that an AI model connected to company software could take on. Anthropic's announcement of May 30, 2024, which made tool use generally available for the Claude 3 models, gave him five. Tool use is Claude's ability to interact with external tools and APIs. The use cases that Anthropic listed were extracting structured data from unstructured text, converting natural language requests into structured API calls, answering questions by searching databases or using web APIs, automating simple tasks through software APIs, and orchestrating multiple fast Claude subagents for granular tasks. For each one, a developer defines a toolset and states the request in natural language, and Claude selects the appropriate tool.